The Zoom plugin for Claude, a partner-built plugin for planning, building and debugging Zoom integrations, includes a versioning reference for the macOS Meeting SDK. One of its compatibility practices has two parts: pin the exact SDK package, and re-test controller/delegate contracts on upgrade. Under this recommendation a project stays on one exact package, and a move to another version comes with a new test of those contracts.